The `customer-inquiry-intake` skill of Anthropic's Claude for Manufacturing plugin tells Claude, when it uses prior jobs as cost comparables for a bid/no-bid recommendation, to cite the specific work orders. Each citation carries the work order's date and what made it comparable, and Claude is to note how old the comparables are. The skill's stated reason is that "a comparable from two years ago was priced in a different material market", so the estimator should weigh it accordingly.